**Q: Where does the `cma-server` value in `metadata.user_id` come from, and can I swap it for our own label? This is self-hosted Claude Managed Agents.**

That label is what the server sends when `inference.metadata.user_id` (`CMA_INFERENCE__METADATA__USER_ID`) isn't set. Set it to replace the label. It is a single identifier, sent as `metadata.user_id` with every model call, and the server prints it in the startup log. The setting applies to the `anthropic` and `foundry` providers, and to `gateway` with `format: anthropic-messages`.

You can change the value, but you can't turn the field off. If the provider or a proxy in the path rejects `metadata.user_id`, every model call fails, so confirm that any proxy accepts it.